The `async_tools` field turns on async tools for a Claude Managed Agents session, which lets the agent keep working while its tool calls run. In the Python SDK, the field is passed to `client.beta.sessions.create` next to the agent ID and the environment ID, with the value `{"type": "enabled"}`:

```python
session = client.beta.sessions.create(
    agent=AGENT_ID,
    environment_id=ENVIRONMENT_ID,
    async_tools={"type": "enabled"},
)
```